Mei, a technical writer at a mapping company, is sorting the firm's agents into those that work alone and those that orchestrate others. The `anthropic_beta_agent` data source in the Anthropic Terraform provider (public beta) reads a Claude Managed Agents agent, and its read-only `multiagent` attribute holds the multiagent orchestration configuration. It is null when the agent is single-threaded, which gives Mei a direct test.

```hcl
data "anthropic_beta_agent" "mapper" {
  agent_id = var.agent_id
}

output "single_threaded" {
  value = data.anthropic_beta_agent.mapper.multiagent == null
}
```

For an agent with a multiagent setup, the details sit in two nested attributes, `coordinator` and `multiagent_20261001`, and those are where she looks next.